An administrator of a Claude Enterprise organization may want to take away the setting that governs how one group, or the whole organization, gets an organization-owned plugin. Removing such an installation setting leaves the plugin's `updated_at` unchanged, so that timestamp does not reveal the removal. The record appears on the Compliance API Activity Feed instead. The Plugins API call for this job is `DELETE /v1/organizations/plugins/{plugin_id}/installation_settings/{target}`, which handles one target per request and requires the `write:plugins` scope on an Enterprise Admin API key.